**Q: I assumed the market commentary from Anthropic's client-report skill would be a long, technical essay written the same way for everyone. Is it?**

It is meant to be neither long nor uniform. The client-report skill, in the meeting-prep-agent plugin of anthropics/financial-services, tells Claude to write a brief market summary tailored to the client's level of sophistication. The commentary covers three things: what happened in markets this quarter, in 2-3 sentences; how that affected the portfolio; and the outlook and positioning rationale, also in 2-3 sentences. On language, the skill's instruction reads: "No jargon for retail clients; can be more technical for sophisticated investors."